**Which event `type` values does my handler need cases for to follow multiagent activity in Claude Managed Agents?**

In a multiagent session of Claude Managed Agents (beta, header `managed-agents-2026-04-01`), each agent works in its own session thread. The session-level stream at `/v1/sessions/{session_id}/events/stream`, called the primary thread, reports on those threads with six event types:

- `session.thread_created`: a thread was created.
- `session.thread_status_running`: a thread started activity.
- `session.thread_status_idle`: the thread's agent is awaiting input.
- `session.thread_status_terminated`: the thread accepts no further input.
- `agent.thread_message_received`: a subagent sent the primary thread's agent a report or question.
- `agent.thread_message_sent`: the primary thread's agent sent a subagent a task or follow-up.

These six cover thread lifecycle and messages between agents. Other events share the stream, such as `workflow_run.*` events when a workflow run is involved.